**How to pin a Managed Agents session to a known-good agent version (Python)**

A Claude Managed Agents session is a stateful interaction with a pre-created agent. To get the same agent configuration on every run, record a version number and pass it when starting sessions.

**1. Capture the version.** The responses of both `agents.create()` and `agents.update()` include `version`. Save that integer next to the `agent_id`. If the agent already exists and nobody recorded the number, call `GET /v1/agents/{id}` and read `.version`, which is the current latest.

**2. Pass it at session creation.** With the Python SDK's beta sessions interface, where `agent` is the agent object returned by the API:

```python
session = client.beta.sessions.create(
    agent={"type": "agent", "id": agent.id, "version": agent.version},
    environment_id=environment_id,
)
```

**3. Know what the unpinned form does.** The version is optional here. The string shorthand resolves to the newest version at session-creation time:

```python
session = client.beta.sessions.create(
    agent=agent.id,
    environment_id=environment_id,
)
```

An object reference with no `version` behaves the same way.

**4. Keep iterating.** Updating the agent is safe for sessions already running on the old version. If a new system prompt turns out to regress, go back to the stored earlier number for new sessions and debug the newer version separately. The pin stays meaningful because a past version can never be edited, so the number you stored always names the same configuration.